**I pulled the `mcp-proxy` image thinking it was only the proxy. A teammate says it handles tunnel provisioning too. True?**

Your teammate is right. For MCP tunnels on Claude Platform, which are in research preview, the `mcp-proxy` image also carries the setup component, a binary called `setup`. It has two documented subcommands. `setup init` provisions the tunnel: it attaches to or creates one, generates a CA and server certificate, registers the CA and retrieves the tunnel token. `setup renew-cert` issues a replacement server certificate signed by the stored CA. Under Docker Compose you call either one like this:

```bash
docker compose run --rm setup init
docker compose run --rm setup renew-cert
```

With Helm, you rely on the chart's hooks and CronJobs.